**An empty constructor looks unfinished**

*I inherited Claude prompt caching code in C# that says `new CacheControlEphemeral()` with nothing inside. Surely the previous developer forgot the type and a duration in seconds?*

Nothing was forgotten. `CacheControlEphemeral`, the cache marker in the Claude C# SDK, works without arguments. The SDK fills in `Type` as `"ephemeral"` for you, and `Ttl`, the lifetime of the cached content, is optional.

When you do want to pick the lifetime, you set `Ttl` to one of two named values, `Ttl.Ttl5m` or `Ttl.Ttl1h`, instead of a number of seconds:

```csharp
CacheControl = new CacheControlEphemeral { Ttl = Ttl.Ttl1h },
```

Where the compiler already knows the target is a `CacheControlEphemeral`, the short form `new() { Ttl = Ttl.Ttl1h }` builds the same object.